Claude Models on Google Cloud (Anthropic managed) lists OpenTelemetry, the vendor-neutral tracing standard, for one more API than its Google managed counterpart does. The two offerings compare as follows:

| Offering | Messages API | Managed Agents |
| --- | --- | --- |
| Anthropic managed | Available, all models | Available, all models |
| Google managed | Available, all models | Not listed |

Messages API requests can therefore be traced on either offering, while tracing of Managed Agents sessions is listed for the Anthropic managed one alone.